**Q: Hand-built IAM roles, Amazon S3, Enterprise Frontier Safeguards. Need a new KMS key. Steps?**

**A:** For customer-owned storage under Enterprise Frontier Safeguards (beta) on Claude Platform, with roles you created using your own tooling, there are five steps, in this order:

1. Delete the External Storage, which is the bucket's registration with Anthropic.
2. Allow every role except `media-erasure` to use the new key.
3. Give Amazon S3 `kms:GenerateDataKey` in the new key's policy.
4. Switch the bucket's default encryption to the new key.
5. Register the bucket again, then activate it.

These steps don't apply to roles created by Anthropic's CloudFormation template or Terraform file, which are set up for one key and have no supported way to use another.